Code that reads advice text on Claude Opus 4.6, 4.7, 4.8, or Claude Sonnet 5 has to change for Claude Opus 5.6 (`claude-opus-5-6`), because the advice from each supported advisor arrives encrypted. The choice of advising model is also limited: a Haiku model, a Sonnet model, or an Opus model older than Claude Opus 5 is rejected, and an unsupported choice can return a 400 error. These rules apply to the advisor tool, which is in beta.